An audiobook publisher is reissuing Pride and Prejudice and wants two pieces of copy from the full text: a discussion of themes and a summary. Release is weeks away. The Message Batches API with prompt caching fits, because both requests can share one `system` list, an instruction block followed by the novel marked with `cache_control`. Only the user message changes. In Python:

```python
import anthropic
from anthropic.types.message_create_params import MessageCreateParamsNonStreaming
from anthropic.types.messages.batch_create_params import Request

client = anthropic.Anthropic()

system = [
    {
        "type": "text",
        "text": "You are an AI assistant tasked with analyzing literary works. Your goal is to provide insightful commentary on themes, characters, and writing style.\n",
    },
    {
        "type": "text",
        "text": "<the entire contents of Pride and Prejudice>",
        "cache_control": {"type": "ephemeral"},
    },
]

message_batch = client.messages.batches.create(
    requests=[
        Request(
            custom_id="my-first-request",
            params=MessageCreateParamsNonStreaming(
                model="claude-opus-5-6",
                max_tokens=1024,
                system=system,
                messages=[
                    {
                        "role": "user",
                        "content": "Analyze the major themes in Pride and Prejudice.",
                    }
                ],
            ),
        ),
        Request(
            custom_id="my-second-request",
            params=MessageCreateParamsNonStreaming(
                model="claude-opus-5-6",
                max_tokens=1024,
                system=system,
                messages=[
                    {
                        "role": "user",
                        "content": "Write a summary of Pride and Prejudice.",
                    }
                ],
            ),
        ),
    ]
)
```

The identical system content increases the likelihood of a cache hit, which in batches is best-effort.